# Decision guide: which setting controls subagent behavior in the Claude Agent SDK?

Subagents are separate agent instances that an application's main agent spawns for subtasks. Different goals call for different settings.

| Goal | Where to act |
| :- | :- |
| Let Claude pick the subagent | The subagent's `description` |
| Ask for one particular subagent | The prompt text |
| Change a subagent per request | A factory called in the `agents` option |
| Prevent forks | An `Agent(fork)` deny rule |
| Show a report word for word | `prompt` or `systemPrompt` on the main `query()` call |

If routing should be automatic, write specific descriptions, because Claude chooses from the task and each `description`. "Performance optimization specialist for query tuning" lets a `performance-optimizer` subagent match a request to optimize queries.

When the right subagent is already known, name it: "Use the code-reviewer agent to check the authentication module".

For settings that depend on runtime conditions, write a function that returns an `AgentDefinition` and call it in the `agents` option of `query()`. The agent is built at query time, so every request can configure it differently.

A fork is a subagent that copies the conversation so far. To rule forks out, set `disallowed_tools=["Agent(fork)"]` in Python's `ClaudeAgentOptions` or `disallowedTools: ["Agent(fork)"]` in the TypeScript options. Other subagent types keep running.

Finally, the parent agent may summarize a subagent's final report. Where users must see the report unchanged, ask for that in the `prompt` parameter or the `systemPrompt` option of the main call.